# Configuration review: Bedrock gateway for the Claude Office add-ins

A colleague submitted these settings for connecting Claude for M365 to Amazon Bedrock through a LiteLLM gateway whose Bedrock pass-through is served under `/bedrock`.

```text
Manifest parameters
gateway_api_format: bedrock
gateway_url: https://litellm.example.com
gateway_auth_header: authorization

Gateway preflight response header
Access-Control-Allow-Headers: *
```

The gateway currently forwards every path and uses an AWS credential shared with other systems.

**Comment 1: `gateway_url` lacks the prefix.** The `bedrock` format is a native Bedrock `InvokeModel` pass-through, and the URL must point at the pass-through prefix: `https://litellm.example.com/bedrock`. Beneath it, the gateway must expose `POST /model/{model-id}/invoke` for complete responses and `POST /model/{model-id}/invoke-with-response-stream` for streaming ones.

**Comment 2: the auth setting is valid but has a consequence.** Without `gateway_auth_header`, the add-in sends the gateway token in `x-api-key`. The value `authorization` moves it to `Authorization: Bearer`.

**Comment 3: the wildcard misses that header.** The Fetch specification excludes `Authorization` from what `*` covers. The CORS preflight response should list the request headers that the add-in sends, with `authorization` named explicitly:

```http
Access-Control-Allow-Headers: x-api-key, authorization, content-type, anthropic-version
```

**Comment 4: users' tokens reach too much.** The add-in itself calls only the two endpoints above, yet a user's gateway token can call any other forwarded path with the gateway's provider credential. On an Anthropic API gateway, the file and batch endpoints are examples of such paths. Please expose only the two listed endpoints to users' tokens, and replace the shared credential with one from an account used solely for this gateway.